**Q: Layout of the `oss-review` memo in claude-for-legal?**

The memo that the `oss-review` skill of Anthropic's `ip-legal` plugin produces after an open source license check follows this order:

1. The work-product header, which comes first and is taken from the team's practice profile.
2. The bottom line.
3. Top-of-memo flags.
4. Per-package blocks, grouped by severity.
5. A jurisdiction note.
6. An outbound check, if applicable, for code the team is preparing to open-source.
7. Approval routing.

Only the outbound check is marked as conditional. The memo is meant for a lawyer, or an engineer with attorney access, to act on.